Rewriting beats deleting for a test that breaks because it only verified that `temperature`, `top_p` or `top_k` was forwarded to Claude. Those keywords raise `TypeError` on the Messages methods of the `anthropic` Python SDK 1.x, but the forwarding behavior is still worth checking. Point the assertion at a parameter that 1.x continues to accept: `stop_sequences`, `metadata`, `service_tier` or `max_tokens`.

```python
# Assert that max_tokens and stop_sequences are passed through
client.messages.create(..., max_tokens=256, stop_sequences=["DONE"])
```